**Which settings can switch off Claude Code's HIPAA mod**

Running `/plugin disable` leaves Claude Code's mod for HIPAA organizations in place, and so does editing any settings file other than managed settings. The switch that works lives in managed settings, inside `enabledPlugins`, where the plugin's identifier is set to `false`:

```json
"enabledPlugins": {
  "cc-plugin-hipaa-default@builtin": false
}
```

That identifier refers to `hipaa-default`, the hooks-based plugin that holds mods' and settings hooks' calls to what an administrator blocked or denied.